**What Claude Tag's authentication error notice does not mean**

"I hit an authentication error and couldn't finish this turn" is about Claude's own request, and it doesn't point at a service that an admin connected to Claude Tag. Two other problems show up differently. A failing credential for a connected service is reported as a tool error inside Claude's reply. A sender in a Slack direct message (DM) whose seat doesn't qualify for DMs gets "Your Claude account is connected, but it doesn't have access in this organization" instead.